Halfway through untangling a concurrency bug, Marguerite wants Claude Code to work harder on the problem. She tries to raise the setting and gets a message of this form:

```
Your organization limits effort for <model>
```

This is an organization effort limit. On Claude Enterprise plans, organization admins can set a maximum effort level per model for each custom role, and Claude Code v2.1.195 or later honors it. Retyping the command won't help, because naming a higher level with `/effort` or `--effort` runs at the cap instead.

The fix has two steps. First, Marguerite asks an organization admin to raise the limit, and since caps are per model she should mention the model named in the message. Second, once the admin has raised the limit, she restarts Claude Code.